Chambers of commerce, regional AI hubs and economic development organizations supplied the audiences for Anthropic's small business AI workshops by inviting their own members. According to Lina Ochman, Head of U.S. SMB at Anthropic, writing in September 2026, a local partner filled the room at every stop. The workshops, run by Anthropic with its build partner Tenex for roughly 100 business owners per stop, made up the Claude SMB Tour.